**Q: What actually shows up in the channel when Claude posts an On-Call Kit handoff?**

The `handoff` skill in Anthropic's On-Call Kit has Claude post a message with the full doc attached or linked. Under the heading "On-call handoff — week of {{date}}", where the date is a template placeholder, the message has these parts:

- **Exec summary**: incident and page counts, plus anything systemic in one clause
- **On-call health**
- **Intake health**
- **Watch this week**
- **Start here**
- **Full doc**: the link

The last line also points anyone new to the channel to `ONBOARD.md`, which explains how to read a diagnosis, challenge one, or silence a routine.